At a craft brewery, the head brewer's assistant holds batch recipes uploaded through the Claude Files API. A freelancer hired to write label copy was given a different API key, one with access to the same workspace. The brewery's developer assumed that the recipes belonged to the brewer's chats and were out of the freelancer's reach.

They are within reach. In the Files API, a file is not scoped to the end user, the conversation, or the session that uploaded it. The boundary that isolates files is the workspace, and any API key with access to a workspace can access any file uploaded there. A second key in the same workspace separates nothing.

To keep the recipes apart from the label work, the developer puts them in their own workspace and accesses them only with keys scoped to that workspace.